Members can get working skills back even when repeated uploads keep ending in `registration_pending` (incomplete skill registration with claude.ai), provided the plugin has an older version that worked. Serving that version again makes the server re-register its skills. Weigh the cost beforehand: the plugin becomes permanently pinned, and new uploads will wait until someone selects them. In the Claude Plugins API, the rollback is done by pointing `served_version_id` at the older version.